Clicking through settings screens is something the operations team at a food-delivery startup avoids. Their order-support assistant runs on Claude Platform, and they keep configuration in reviewed scripts. Now they want Claude's stored data encrypted with a key from their own cloud, and they would like that step to be programmatic as well.

On Claude Platform, a customer-managed encryption key (CMEK) can also be added and attached with the Admin API. CMEK means the team creates the key in its own AWS KMS, Google Cloud KMS, or Azure Key Vault, and Anthropic uses it to encrypt certain data at rest. An eligible organization first has CMEK turned on through its Anthropic account team, and setup on Claude Platform needs the Organization Admin role. The script deserves careful review before it runs, because an attached key can't be removed or replaced.